Teams that want Claude to operate a desktop through Amazon Bedrock, Microsoft Foundry or Claude Platform on AWS work, as of October 2026, with the earlier beta computer use tool versions. Requests there need a beta header (a request header that switches on a beta feature) and a different `tools` entry. On the Claude API and on Claude Models on Google Cloud (Google managed), developers can use the computer toolset, which Anthropic's Python and TypeScript SDKs offer as a beta class.